When someone signs up for Fatima's community running club through her web app, she would like a welcome message to arrive from the app's own address and not from her personal inbox.

The Ample Computer plugin in the Claude marketplace offers this, with one condition: it is for paid plans. Its listing says Claude can send email from the app's own address, such as `hello@yourapp.ample.run`. New Ample Computer accounts start on the free plan, so Fatima would need a paid plan before her club's welcome messages could go out this way.

The plugin's email tools are:

- `ample_email_disable`
- `ample_email_enable`
- `ample_email_get`
- `ample_email_preview`
- `ample_email_send`
- `ample_email_status`
- `ample_email_template`